**Q: We route conversations between Claude models mid-thread. I assume any Claude model can pick up the reasoning Claude Fable 5.2 left behind, so the router needs no review when we migrate?**

That assumption doesn't hold. Most models can't read the thinking blocks, which carry the model's reasoning, that Claude Fable 5.2 produces. When you migrate to Claude Fable 5.2, go through every router or fallback that hands a conversation from one model to another and check which of those switches keep the reasoning.

Don't count on an error to flag the problem. Switching a conversation from Claude Fable 5.2 back to Claude Fable 5.1, for example, drops those thinking blocks without an error, so the loss is easy to miss.